The working indicator in Claude Tag, Claude's Slack product, appears at the bottom of a thread once a message has been sent, and it means Claude picked the message up. Its form depends on where the conversation is. In a channel thread, the indicator carries a **Stop** button. In a DM, it reads "is thinking…", and no **Stop** button is available.